**Laboratory tests in the clinical-trial-protocol skill**

The clinical-trial-protocol skill in Anthropic's healthcare plugin specifies the laboratory tests for protocol Section 8.2, Safety and Other Assessments. Hematology is a complete blood count (CBC) with differential, run on an automated hematology analyzer, with fasting not required. Chemistry is a comprehensive metabolic panel, plus creatinine clearance calculated by the Cockcroft-Gault equation. Coagulation tests (PT/INR and aPTT) and urinalysis are added only if relevant to the study. The reference ranges are the local lab's normal ranges.